**Q: We require the sandbox for Code sessions in Claude Desktop on 3P. I was told that rules out Code Mode entirely. Still true?**

Not on current versions. From Claude Desktop 19.39161.0 onward, an administrator of Claude Desktop on third-party (3P) can let users turn on Code Mode even in Code sessions that use the sandbox. Code Mode is an experimental Claude Code feature in which Claude writes scripts that call its tools.

Weigh the risk first, because those scripts run outside the sandbox. A web page or a file that misleads Claude can cause a script to act with the user's full access and to contact hosts that aren't in `allowedEgressHosts`, the list of hosts that shell commands can reach. Code Mode also remains off under `allowedWorkspaceFolders` and under limits on built-in tools.